**`"permission_policy": {"type": "auto"}` on `add_ticket_note` (Python)**

`"permission_policy": {"type": "auto"}` on a custom tool in Claude Managed Agents (beta) has the server evaluate each call. The server relies on the tool's name and description, so the description should say what the tool changes. Make your application act on each call's outcome and update the SDK first.

```python
agent = client.beta.agents.create(
    name="Support Agent",
    model="claude-opus-5-6",
    tools=[
        {
            "type": "custom",
            "name": "add_ticket_note",
            "description": "Add an internal note to one support ticket and return the note ID.",
            "input_schema": {
                "type": "object",
                "properties": {
                    "ticket_id": {"type": "string", "description": "The ticket ID"},
                    "note": {"type": "string", "description": "The text of the note"},
                },
                "required": ["ticket_id", "note"],
            },
            "permission_policy": {"type": "auto"},
        },
    ],
)
```